Token counts on Claude Sonnet 5.6 run about 30 percent higher for the same text than on Claude Sonnet 4.6, Claude Sonnet 4.5, Claude Sonnet 4 or Claude Haiku 4.5. The price per token moves differently depending on the starting model. It is lower on Claude Sonnet 5.6 than on those three Sonnet models, and higher than on Claude Haiku 4.5, where the price increase comes in addition to the larger count.